**Observation log: one Cowork session through a retention change**

An illustrative log, with invented periods, from an engineer at a Claude Enterprise organization without HIPAA readiness. It follows one local session (Cowork in Claude Desktop) through `GET /v1/compliance/apps/sessions/local/{session_id}`. The organization's custom conversation retention period for chats starts at 30 days.

**Day 0.** The first Claude API inference call is captured. The endpoint returns the session object directly, with no envelope or transcript.

**Day 20.** The user sends one more prompt. `created_at` is day 0 and `updated_at` is day 20, both in UTC.

**Day 31.** `created_at` now reads day 20. Retention applies call by call, the day-0 call has expired, and the field reports the earliest call still retained. `updated_at` has not moved.

**Day 35.** An administrator lengthens the period to 180 days. The day-0 content does not return, because a longer period cannot restore what has already expired.

**Day 51.** 404. The day-20 message was captured while 30 days was in effect and was stored for that period, so every call has now aged out. The engineer knows the cause only from this log. The response looks identical for a session that does not exist, one outside the organizations the key can read (including under another parent organization), and one under zero data retention. A malformed ID would have produced 400.

**Margin note on the opposite edit.** Had the period been shortened on day 35, the effect on reads would have been immediate: as soon as the setting changes, the endpoints stop returning activity older than the organization's current period.